**Is there an Anthropic webinar about drug companies using Claude?**

Yes. Anthropic has a webinar titled "Claude for Life Sciences: Accelerating Discovery from Hypothesis to Breakthrough." Its subject, as Anthropic describes it, is how leading pharmaceutical companies and research institutions are transforming their research and development (R&D) operations with Claude. The webinar is offered on demand. Life sciences industry leaders also speak in it about how they are driving AI transformation at scale, so it covers the organizations' own accounts along with Anthropic's view of Claude in R&D.